**The Console looks unfamiliar after setup**

A genealogy app's backend developer has used the company's Anthropic organization for a year. After setting Claude up through a Google Cloud project, she clicks through to the Claude Console and doesn't recognize the organization that she is signed in to. She suspects that she made a mistake.

This is the expected result. Setup for Claude Models on Google Cloud (Anthropic managed) creates a new Anthropic organization for the Google Cloud project. It stands apart from any Anthropic organization that the company already has, and a Claude Enterprise organization is no exception.

Clicking **Open Claude Console** on the Claude page in the Google Cloud console signs her in to that new organization at `platform.claude.com`. The workspace ID that she passes on to her teammates comes from there.